**Which endpoint holds a Cowork session started from a phone?**

Cowork sessions launched from claude.ai on mobile, or from claude.ai on the web, are retrieved in two steps. First list them with `GET /v1/compliance/apps/sessions/remote`, then fetch a chosen session's transcript with `GET /v1/compliance/apps/sessions/remote/{session_id}/messages`. A Compliance Access Key that the organization already has will do, used with the `read:compliance_user_data` scope. These are the remote session endpoints of the Compliance API, first offered to Claude Enterprise organizations as a beta on August 3, 2026.